**Our shared client config adds a beta to every call. Does that affect approval checks?**

*Experienced developer:* Our wrapper attaches a beta named `user-profiles-` something to all Claude API user profile calls. I assumed an extra beta can only add fields. Can I reuse the wrapper to see whether Anthropic approved an end customer for zero data retention (ZDR)?

*Answer:* That assumption fails here. Some betas whose names begin with `user-profiles-` drop the status from the response, so an approved customer could look as if they have none. Send the approval check with no beta carrying that prefix. Retrieve the user profile by its ID and read `programs.efs.features.data_retention_exemption.status`. Either bypass the wrapper for this request or strip those betas from it.